Three instruction files written for an AI coding tool all contain a pasted copy of the same build guide. When the build process changes, a logistics company's platform engineer updates two copies and misses the third. He wants a way to avoid keeping duplicates in step.

One answer comes from Skyline, the open source protein analysis software at the University of Washington's MacCoss Lab. Its principal developer, Brendan MacLean, writes his Claude Code skills according to a principle called "reference do not embed." A skill is a unit of capability or expertise, in an open format, that an agent can load. Under his principle, each skill points into a central documentation knowledgebase instead of duplicating its content, which keeps the skills lightweight and easy to maintain. The engineer would put the build guide in one central place and reduce each skill's copy to a pointer to it.